**Two separate questions: where code runs, and how MCP servers are reached**

During planning for an HR onboarding agent, one engineer claims that running the agent's code on company hardware will automatically connect it to the company's internal MCP server. Another thinks a tunnel would move the code in-house. Both are mixing up two independent features of Claude Managed Agents (beta).

Self-hosted sandboxes decide where the agent's code runs, placing tool execution on infrastructure you control. MCP tunnels decide how Anthropic reaches MCP servers in your network. Either can be used without the other.

Because this team wants execution and tool access to stay inside its boundary, it should use both: a `self_hosted` environment served by its own worker, and a tunnel to the MCP server. Tool inputs and outputs still flow to Managed Agents on Anthropic's side so that Claude can decide what to do next.